A failing tool does not end an agent's run in the Claude Cookbook tool evaluation notebook published September 10, 2025 (Python, model `claude-sonnet-4-6`). The model receives the failure as its tool result: a string that opens with "Error executing tool", names the tool, gives the error message, and then carries the full Python traceback. The agent loop produces it by catching `Exception` around the tool call:

```python
tool_response = f"Error executing tool {tool_name}: {str(e)}\n"
tool_response += traceback.format_exc()
```

The traceback text comes from `traceback.format_exc()`.